**Why does Claude Fable 5.2 write near-copies of functions that already exist in my repo? I figured a strong model would refactor by default.**

It depends on whose code the model believes it is editing. Claude Fable 5.2 is attentive to code ownership. In Anthropic's tests on small coding tasks, when the prompt was silent about ownership or described the code base as belonging to someone else, the model tended to extend the structure already there, even where that meant duplicating code.

Telling it that the code base was its own changed the behavior. It then often merged duplicated code, and it sometimes fixed related problems that nobody had asked about. If your prompt never mentions ownership, that would fit what you're seeing.